**Cross-session messaging in Claude Code**

Cross-session messaging lets Claude list your other Claude Code sessions and send them messages. The other sessions can be on the same machine, on another machine, or in the cloud. With it, sessions you run yourself pass findings and status between themselves, and that includes sessions dispatched from agent view, the research-preview screen for background sessions. It supports parallel work but is not itself a way to run agents.